After several acquisitions, a fleet-telematics vendor has Claude calls scattered across codebases and one cURL script. It is leaving Claude Models on Google Cloud (Anthropic managed) for Claude Models on Google Cloud (Google managed), and each team asks which name to search for.

Install the SDK package that provides the Google managed client, then swap the import and client. `AnthropicGoogleCloud` gives way to `AnthropicVertex`, and these languages use their own names:

| Language | Remove | Use |
| --- | --- | --- |
| C# | `AnthropicGoogleCloudClient` | `AnthropicVertexClient` |
| Go | `googlecloud.NewClient()` | `vertex.WithGoogleAuth()` |
| Java | `GoogleCloudBackend` | `VertexBackend` |
| PHP | `Anthropic\GoogleCloud\Client` | `Anthropic\Vertex\Client` |
| Ruby | `Anthropic::GoogleCloudClient` | `Anthropic::VertexClient` |
| Rust | `google_cloud::Client` | `vertex::Client` |

The cURL script takes more work, because its URL, headers, and body all have to be new.